For an internal report at a travel agency, Lena wants to show the human-readable name of each workspace where a federation rule has been turned on, since tagged IDs mean little to her managers. She asks whether that name will be there the moment a rule is enabled.

The `anthropic_federation_rule_workspace` resource in the Anthropic Terraform provider (`anthropics/anthropic`, in public beta) has a read-only String attribute for this, `workspace_name`, which is the workspace display name. Its availability depends on the operation. It is populated when listing, but it is null in the enable response, the reply that comes back when the rule is enabled for the workspace.

Lena's report therefore cannot rely on the enable response for a display name. The workspace's tagged ID is a separate value, held in the required `workspace_id` argument and the read-only `id` attribute.